**Giving a Claude commerce agent your brand, flows and UI**

To set who the agent is, fill in `brand_name`, `assistant_name` and `brand_voice` on the shopping or merchant config of Anthropic's Claude Commerce Agents. To teach it another flow, create a directory holding a `SKILL.md` in `shopping-agent/skills/` or `merchant-agent/skills/`. To show interface elements specific to your domain, follow the seven that the four example verticals include, each of which is a `PresentationExtension`.